# How to keep a personal Claude Code skill elsewhere on disk and extend it into a plugin

A Claude Code skill is a folder with a `SKILL.md` instruction file. These steps keep that folder in a directory of your choice and later give it plugin components.

**1. Link it into your personal location.** Personal skills live at `~/.claude/skills/<skill-name>/SKILL.md` and load in all your projects on this machine, though not in Cowork or cloud sessions. The `<skill-name>` entry may be a symlink:

```bash
mkdir -p ~/.claude/skills
ln -s ~/my-skills/summarize-changes ~/.claude/skills/summarize-changes
```

Claude Code follows the link and reads `SKILL.md` from the target. Enterprise and project locations accept such links too, and pointing more than one of them at the same directory loads the skill a single time.

**2. Add a plugin manifest when the skill needs more.** Placing a `.claude-plugin/plugin.json` in a personal or project skill folder lets Claude Code load the folder as a plugin named `<name>@skills-dir`. It can then have its own agents, hooks, and MCP (Model Context Protocol) servers. Two conditions apply:

- Your administrator must not have blocked skills-directory plugins, in either location.
- In a project's `.claude/skills/`, you must accept the workspace trust dialog first.

Plugin skills handle symlinks differently from the locations in step 1, so don't assume the same link behavior for them.

**3. Ship it in a plugin to reach a team.** A plugin holds skills at `<plugin>/skills/<skill-name>/SKILL.md`. They load wherever the plugin is enabled, and the command carries the plugin's name in the form `/plugin-name:skill-name`.